Two very different requests land on a freelance developer's coding agent in the same week. One is a precise, twelve-page design for a warehouse slotting engine. The other is a rambling client email that mixes a bug report, a pricing question and a half-formed feature idea, and ends with "what should we do first?"

Claude Fable 5 improves on Claude Opus 4.8 for both. For the design, the relevant gain is first-shot correctness on problems that are complex and well specified: early testers reported single-pass implementations of systems that had earlier needed days of iteration. The developer should hand over the whole specification, since the gain applies to well-specified work.

For the email, the gain is in navigating ambiguity. Claude Fable 5 performs well when it receives a complex, multithreaded request and is asked to determine the next steps.